Rotation of a webhook's signing secret remains possible on Claude Platform on AWS under an AWS IAM policy that denies only `aws-external-anthropic:Create*`, `Update*`, and `Delete*`. Those patterns catch `CreateWebhook`, `UpdateWebhook`, and `DeleteWebhook`, but the rotation route has an action whose name begins with another verb. To stop all writes under `/v1/webhooks`, deny those three actions and add the one the wildcards miss, `RotateWebhookSecret`.